**Why "the set looks reasonable" is not a review**

Telling the owner of a Claude application that a proposed test set "covers the main flows and looks reasonable" gives them nothing to verify. They need the real text of the inputs in front of them, not a digest. Any comment on the set should be a number or a pointer, such as how many cases carry a given tag, which case ids are meant, or what score was measured. These two requirements, actual inputs and quantitative observations, define input approval for an eval.